The unified HIPAA configuration, an organization setting on Claude Enterprise plans, includes seven things: chat, Claude Code (local mode), Cowork (local mode), unified Claude, Claude Code cloud sessions, scheduled tasks that run in the cloud, and Remote Control. "(local mode)" refers to a local session, not one that runs in the cloud. The configuration also restricts features in these products. Cowork in the cloud outside unified Claude is not included.